Customers of Claude Models on Google Cloud (Anthropic managed) can use a customer-managed key (CMEK), their own key for encrypting their data, without having a bucket. They reach the Claude Console through the Google Cloud console and follow the steps for their own key when adding cloud resources. The permission differs from the usual Organization Admin requirement: the person doing the setup needs `roles/claude.admin`.